**What the tres-cost-basis skill cannot reach**

The tres-cost-basis skill of the TRES Finance plugin for Claude Code operates through an MCP GraphQL API, and that API does not expose everything the TRES backend does. The skill documents five cost basis features that exist in the backend yet fall outside what it can perform.

The first is the per-wallet reallocation flow, a two-phase process that goes from a unified inventory to a per-wallet split. It is an internal backend operation that org settings trigger, and it cannot be called directly via API.

Viewing raw inventory queue details is the second. `FifoCostBasisQuery` does offer the field `assetRunningQueueFifo`, but its output is large JSON blobs, so the skill recommends the TRES dashboard or the exported COST_BASIS_STACK_PER_ACCOUNT and COST_BASIS_STACK_PER_ASSET reports for that data.

Short position tracking, also called the loan queue, comes third. It is configured at the org-settings level and computed automatically, and no direct API exists for viewing or manipulating it.

Fourth are the calculation internals. CostBasisCalculator and CostBasisManager make up an engine that runs on the server; the skill can trigger a run and read results, while calculation flow, caching and S3 queue persistence stay out of its control.

The last item is internal transfer cost basis mapping. When assets move between wallets in an internal transfer, cost basis is carried over automatically, with no per-transaction setting in the API.

When a user asks about any of the five, the skill tells Claude to direct them to the TRES Finance dashboard or to suggest exporting the relevant cost basis report for offline analysis.